**Comparison: two ways to hand work to agents in Rillet**

Rillet's Claude Marketplace listing contrasts the product with traditional ERPs (enterprise resource planning systems), which it says were designed solely for humans. Rillet, described as the agentic ERP built for Continuous Close, is said to be built from the ground up so that humans and AI agents can work together. Two of its listed capabilities show different ways a person can pass work to an agent.

| | Aura Flow | Actions through Claude |
|---|---|---|
| Purpose | Delegating recurring accounting work | Letting Claude take action |
| What the user does | Describes an accounting process in plain English | Works directly through Claude |
| What gets done | The described process is executed on schedule | Invoices are created, payments recorded and contracts amended |
| Stated control | Every step is logged | Actions stay within existing permissions and controls |

Aura Flow suits a process that comes around again, since it runs on a schedule once the process has been described. The second route covers three named actions: creating an invoice, recording a payment and amending a contract.

The listing also makes a general claim about how agents operate in the product. Claude connects directly to Rillet, which supplies AI agents with the context and tools to reason, carry out multi-step accounting workflows and act. Every answer and action, it says, is grounded in the company's live ledger, transactions, contracts and accounting policies, with humans retaining control.